**Questions and answers on Step 5 of the estate-and-tax-brief skill**

*What does Step 5 check?*
In Anthropic's Claude for Financial Advisors plugin, this step ("Compare") tests each account and position against the household's estate plan. One test is titling: the plan may call for a trust while the account remains titled individually. The other is the beneficiary: an ex-spouse may still be listed, a minor may be named directly with no trust or UTMA wrapper, or no beneficiary may be on file where one is expected.

*Who runs the comparison?*
The skill sends it to a subagent through `Agent(claude-for-financial-advisors:titling-compare)`. The call sets `run_in_background: false`, which keeps it in the foreground so that the result comes back within the same turn.

*What if the subagent fails?*
Claude is told to do the work by hand in three cases: the dispatch errors, the concurrent-subagent limit causes a refusal, or nothing has returned by the point where the turn would end. Ending the turn with the comparison outstanding is not allowed.

*How does an unfunded trust appear?*
Along with the comparison table and the mismatches assigned to High, Medium or Low tiers, the subagent lists intended items that have no matching account at all. An unfunded trust shows up in that list.

*What does the subagent leave alone?*
It categorizes without ordering inside a tier, so ranking by dollar size and consequence waits for Step 6. It offers no fix and never states that a mismatch is legally deficient.

*Is an unsigned trust document a Step 5 finding?*
No. A problem internal to one document is a Step 2 observation. Step 5 covers accounts titled against the plan's intent, and the brief keeps the two apart.